**`get_completion` for the final answer**

`get_completion` is the Python helper that sends a prompt string to Claude in the Claude Cookbook's Pinecone RAG tutorial of February 18, 2024. It calls `client.completions.create` from the `anthropic` Python SDK with `model="claude-2.1"` and `max_tokens_to_sample=1024`, a pattern written for that older model. For the final answer it receives the output of `create_answer_prompt`, a string in the `\n\nHuman: ... \n\nAssistant:` format.

```python
def get_completion(prompt):
    completion = client.completions.create(
        model="claude-2.1",
        prompt=prompt,
        max_tokens_to_sample=1024,
    )
    return completion.completion

answer = get_completion(create_answer_prompt(results_list, USER_QUESTION))
```